A home-renovation planner for iPhone keeps long chats with Claude, sent straight from the phone with no key in the app. The developer is moving it to Claude Opus 5.6 and wonders whether anything besides the model choice needs updating.

Two documents do. Claude Opus 5.6 and Claude Fable 5.2 are examples of Covered Models, which require 30-day data retention. When an app that authenticates with App Attest (the keyless method for iOS and macOS apps) calls one of them, Anthropic retains the request and the response. The retained request includes the earlier messages that it contains, not just the newest question about floor tiles.

He should declare this retention in the app's App Store privacy details and in its privacy policy. App Attest is used through the Claude for Foundation Models Swift package, a beta requiring the OS 27 betas.